When `gh pr` fails in a Claude Code session on a self-hosted runner, the likely reason is that those commands depend on GitHub's GraphQL API. GraphQL is not carried by the self-hosted Agent Proxy, a public beta, and git over SSH doesn't work through it either. The way to let Claude open pull requests behind this proxy is GitHub's REST API, so grant sessions access to that API instead.